**Keeping internal figures out of the customer's quote**

Hours, ranges, rates, paths and basis labels must never appear in the quote that a customer receives. To keep a record of how the price was reached, a second document is produced alongside it: the internal cost-basis sheet, which is the only one of the pair where rates are displayed. This split into a customer quote and an internal sheet is specified by the `quote-build` skill in the Claude for Manufacturing plugin.